`@zoom/probesdk` is the npm package through which the Zoom Probe SDK is distributed, with its page at https://www.npmjs.com/package/@zoom/probesdk. Sample source code for the SDK lives in the GitHub repository zoom/probesdk-web, at https://github.com/zoom/probesdk-web. Both locations are recorded in the Probe SDK reference map of the partner-built Zoom plugin for Claude, which is kept in the repository anthropics/knowledge-work-plugins.